**Looking beyond preserving the old model's style**

Stronger handling of complex topics, closer adherence to instructions, and better brainstorming and collaboration are benefits a user might overlook while trying to recreate a deprecated Claude model. Anthropic says such improvements are often found in its newer models, though they may arrive together with changes. Exploring those changes is one of Anthropic's recommendations for adapting to Claude model transitions, meant to complement the effort to keep what a user liked before.